An automation specialist is tired of drawing every branch of a long process in advance. She asks whether some or all of the decisions could be worked out while the process is running.

Tines, a workflow automation platform for security and IT teams, offers a feature called Agents for this. Anthropic's case study on Tines says Agents launched in late June 2025 as what was then the company's latest tier 1 product. It uses Claude Sonnet to enable fully or partially agentic workflows with reasoning and tool use, so a workflow can be agentic throughout or only in part. According to the case study, these agents can handle workflow logic dynamically during execution, which reduces complex multi-step processes to single operations.